Twelve months is the cutoff for listing an entity as lacking a recent good-standing confirmation. Any entity not confirmed within the last 12 months is named in a list, next to a count of how many entities out of the total have confirmed good standing and the date of the last confirmation. These three items make up the good-standing part of the `--report` output in the entity-compliance skill, which belongs to the corporate-legal plugin in `anthropics/claude-for-legal`.